Convinced that her freelancer's formatting skill is harmless, Beatriz, a content manager, has uploaded it to Claude three times. Each attempt ends in the same block, almost immediately, and she is about to try a fourth.

Repeating the upload won't help. Skill and plugin scanning, the malicious-content check on Claude Enterprise plans, returns the same result for a skill that hasn't changed, and cached results explain why the answer arrives so fast. When a block looks like a mistake, the way forward is to edit the skill and upload it again. The edit has to address what was flagged. Beatriz should read the banner, which gives the specific reason, change the part of the skill it points to, and then submit the revised file.